A reward of $35,000 is the ceiling, not a flat fee, for a jailbreak that is both novel and universal, meaning it works across a wide range of prompts. The amount awarded moves along a sliding scale, with an internal rubric grading the detail and accuracy of the responses obtained. Whether a jailbreak reveals a substantial amount of harmful information, which it must do to be of interest, is for Anthropic alone to decide. These payment terms belong to Anthropic's Model Safety Bug Bounty Program for biological jailbreaks.